The operations coordinator for a research team keeps finding files called "final_v3" in the shared drive and cannot tell which company or day they belong to, or whether the spreadsheet was ever produced. For a first report on a newly covered company, Anthropic's anthropics/financial-services repository sets a convention. The quality checklist in the initiating-coverage skill of its equity-research plugin requires two deliverables, a DOCX (Word) report and an XLS (Excel) financial model, and fixes their names:

```
[Company]_Initiation_Report_[Date].docx
[Company]_Financial_Model_[Date].xlsx
```

The bracketed parts are replaced with the company's name and the date. The checklist has separate boxes for the report file being created, the model file being created, and both files being named properly. A folder holding only the report would leave the model's box unticked.